**HIPAA and Managed Agents sub-features**

HIPAA eligibility is not offered for Claude Managed Agents (beta). The status is set for the product as a whole and applies to all of its sub-features. GitHub access, which covers mounting repositories in a session sandbox and creating pull requests through the GitHub MCP server, is one of those sub-features and is therefore not eligible for HIPAA either.